**Q: Someone changed a setting on one of our workspaces. Can the Compliance API show me the old value, or only that something happened?**

It can show both the old and the new value. Query the activity feed with GET `/v1/compliance/activities` and filter on the workspace update type:

```
GET /v1/compliance/activities?activity_types[]=platform_workspace_updated
```

Each `platform_workspace_updated` activity records that a workspace was updated, and `workspace_id` gives the tagged ID of that workspace. The detail is in the `updates` array. Every entry has a `type` naming the field that changed, a `previous_value` from immediately before the change, and a `current_value` from immediately after it. Both values are strings. The `updates` array is optional, so your code should handle an activity that arrives without it.